Before reusing an automated pull request reviewer, a platform engineer asks a practical question: which shell commands and tools does it declare that it may use? He is reading the `review-pr-ci` command in the anthropics/claude-cookbooks repository, stored at `.claude/commands/review-pr-ci.md`.

The answer is in the frontmatter, the metadata block at the top of the file, under `allowed-tools`:

```
allowed-tools: Bash(gh pr diff:*), Bash(gh pr view:*), Bash(gh pr review:*), Bash(git diff:*), Bash(git log:*), Task, Read, Glob, Grep
```

Five entries are Bash patterns: three for `gh pr` (`diff`, `view` and `review`) and two for `git` (`diff` and `log`). The other four are Task, Read, Glob and Grep. Several entries line up with the command's steps. `gh pr view` and `gh pr diff` gather the pull request's context, Task runs the code-reviewer agent, and `gh pr review` posts the finished review.